Moving a newsletter platform's fact-checking agents from Google Kubernetes Engine (GKE) to Amazon EKS, a developer copied the old Helm values and began guessing which lines to change.

Guessing isn't needed. Self-hosted Claude Managed Agents selects the kind of cluster with `platform` in `cma-values.yaml`: `eks` for Amazon EKS, `aks` for Azure Kubernetes Service, or `generic` for any other cluster.

```yaml
platform: eks
```

All three need the upstream Agent Sandbox controller with its extensions, along with a network plugin that enforces NetworkPolicy. Each also has further requirements of its own for a sandboxed runtime.

The release archive's `kubernetes/chart/examples/` folder holds a complete values file for each kind of cluster, which makes a better starting point than the GKE file. Read the Amazon EKS example before adopting it, because it deletes a session's files after 7 idle days.